**As Owner, I have the engineer's CA list after an MCP tunnel token leak in Claude Enterprise. What counts as "unknown," and is revoking it the end of the matter?**

Compare the list of certificate authorities (CAs) with **Certificates** on the tunnel's page, and check each token too. A certificate or token is unknown when no cluster or host uses it and no Owner recognizes it. Revoke it, unless the unrecorded-CA exception applies: a case such as a failed replacement, lost CA, or return to the old CA, where a running proxy might still serve that CA and its fingerprint was never recorded. Then you revoke no certificate and contact your Anthropic account team.

Revoking doesn't finish the job. In either case, go on to the compromised MCP tunnel procedure.